**Fill in the blanks: timing one Claude request per effort level in Python**

Effort controls how many tokens Claude spends on a response. The loop below, written for the Anthropic Python SDK, repeats a request and alters only that setting. Assume that `client = anthropic.Anthropic()` and a `prompt` string already exist. Complete the four gaps.

```python
for effort in (__A__):
    started = time.monotonic()
    response = client.messages.create(
        model="claude-opus-5-6",
        max_tokens=16000,
        __B__,
        messages=[{"role": "user", "content": prompt}],
    )
    seconds = time.monotonic() - started
    details = __C__
    thinking = __D__
    output = response.usage.output_tokens
    print(f"{effort}: {output} output, {thinking} thinking, {seconds:.1f}s")
```

**Gap A** is `"low", "medium", "high", "xhigh", "max"`. These are the five values in Anthropic's example, but some Claude models do not offer all of them. Before you run the loop, look up which models support `max` and `xhigh` on the Effort page of the Claude Platform documentation, and delete any level that your model lacks.

**Gap B** is `output_config={"effort": effort}`. The level travels as a string under the key `effort`, nested inside `output_config`.

**Gap C** is `response.usage.output_tokens_details`, the object that holds the thinking count.

**Gap D** is `details.thinking_tokens if details else 0`. The condition lets the loop record 0 when a response arrives without the details object.

**Follow-up question.** Which arguments stay fixed from one pass to the next? The model, the `max_tokens` value of 16000 and the messages are all constant, so effort is the only input that the loop changes. Each pass prints one line with output tokens, thinking tokens and elapsed seconds to one decimal place.